Step 5 of Task 5 (Report Assembly) in Anthropic's initiating-coverage skill, titled "Integrate Company Content from Task 1", tells Claude to use the Task 1 research document almost verbatim and adds "DO NOT rewrite." The stated reason is that this 6-8K-word company research is already professional, substantive analysis. Three jobs remain: converting markdown to DOCX formatting, inserting relevant charts from Task 4 (the charting task) inline, and making minor style adjustments so formatting matches the rest of the report.